A developer whose backend is written in Go, Ruby, Python, JavaScript, or TypeScript can reach Claude through a library that Anthropic provides for that language. A developer who prefers to skip a library can have the server send plain HTTP requests instead. These are the two options for server-side access to the Anthropic API: plain HTTP or an official Anthropic SDK.